**Does upgrading the SDK change the API version, even on Bedrock or Google Cloud?**

I figured a major Anthropic SDK upgrade only changes client code and my requests stay on `2023-06-01`. Is that so?

**Answer:** No. Older SDK and CLI releases put `anthropic-version: 2023-06-01` on every request. The new major versions, such as Python 2.0.0, TypeScript 1.0.0, and `ant` CLI 2.0.0, send `2026-10-21`, and their Amazon Bedrock and Google Cloud clients do likewise. The breaking changes therefore apply: removed parameters like `temperature` and old field names like `group_id` have disappeared from SDK types and from CLI flags and output.

On Amazon Bedrock, `2026-10-21` is offered only for Claude 4.7 and later models. For calls to models numbered 4.6 or lower there, stay on your current SDK version.